**Regeneration and hand edits in anthropic-sdk-typescript**

In anthropics/anthropic-sdk-typescript, new generator output is merged with hand edits. An edit to a generated file thus survives regeneration, though it can conflict with it. The repository's CLAUDE.md says that changing lines the generator writes, such as a method's parameters or how it builds the request, is likely to conflict the next time the spec changes. Adding a new file, a new method or a block in a method body is usually fine, even a large one. When resolving a conflict with a codegen push, contributors don't bring back code the generator removed.